**Claude Opus 5.6 or Claude Sonnet 4.6 on Foundry: which host?**

Wanting adaptive thinking (Claude deciding for each request how long to reason) from Claude Opus 5.6 or Claude Sonnet 4.6 narrows the hosting choice on Microsoft Foundry. Neither model is among the seven for which Azure hosting offers the feature through the Messages API. The same gap affects Claude Opus 4.7 and 4.6, Claude Fable 5, 5.1 and 5.2, and Claude Mythos 5, 5.1 and 5.2. For all of these, the Foundry option that has adaptive thinking is Microsoft Foundry (hosted on Anthropic).